**An email that waits on the agent's last word**

A rare-book dealer's app emails an appraisal digest after an agent's batch job. The email goes out only when the agent writes its wrap-up, and some digests never leave.

In Claude Managed Agents (beta), `workflow_run.status_ended` is always the last `workflow_run.*` event of a workflow run, the execution of an agent-written program. It includes `result`. The agent then gets a turn to read how the run ended, with exceptions:

- At the budget, or while the primary thread waits on your client, the turn comes later. With async tools, the agent can read how a run ended while a call waits on your client.
- After an interrupt, it might not come. Send a `user.message`, or read `result` yourself.
- After an archive or termination, it doesn't come.

The app should record `result` at the end event and have a fallback email for the last two cases.